A drop of no more than 5–10 percent in accuracy is the goal for support tickets written in a non-primary language when Claude performs the routing. Finding out whether a system meets it means measuring how accurately tickets get routed in each language that customers use. In the list of criteria for LLM-based (large language model) ticket routing, this check is known as multilingual handling.